An auction house wants lot descriptions ready faster, and its engineer has two changes that look safe: use a smaller Claude model, and load the consignor's records ahead of the first request. Neither is guaranteed to help. A smaller model can finish a task later, and a prefetch, which fetches data in advance, can delay the first token.

The approximate equation for a Claude API task is calls × time to first token + output tokens ÷ output speed + everything else. It is first-order, so it sets the order in which to try things and gives no verdict; effects like these two show up only in measurement. The engineer tries each change separately, timing it beside the current setup on the same lots, from the same client, within one run. A change counts as a win only when the wait fell and the eval shows that description quality held.